# Onboarding Memo: Our Claude Agent That Operates the Scheduling App

Welcome to the team. Our agent drives a desktop scheduling application through computer use, the capability in which Claude works from screenshots of an interface. This memo explains three choices that you will see in the project.

**Why we run Claude Opus 4.6.** Claude Opus 4.5 and Claude Opus 4.6 both have better vision than the Claude models that came before them, and that improvement carries into computer use. They interpret screenshots and UI elements more reliably, which matters for an app full of dense calendars and small buttons.

**Why we send several screenshots at once for reports.** The weekly report compares four calendar views and pulls the bookings out of them. Data extraction and image processing are areas where these two models do better than previous Claude models, particularly with multiple images present in context.

**Why bug recordings become frames.** When a tester sends a video of a failed run, we break it up into frames before asking for an analysis. That is how Claude Opus 4.5 and Claude Opus 4.6 can be used on video.

Your first ticket is to add zooming. Giving Claude a crop tool, or an agent skill for the same purpose, lets it "zoom" in on the part of an image that is relevant, such as one crowded afternoon on the calendar. Testing has shown a consistent gain on image evaluations when Claude can do this. Start from the recipe that Anthropic created, at https://platform.claude.com/cookbook/multimodal-crop-tool.